Canvas setup in Anthropic's algorithmic-art skill (anthropics/skills repository) follows the standard p5.js structure of two functions. `setup()` calls `createCanvas(1200, 1200)` and initializes the system. `draw()` holds the generative algorithm, which can be static, using `noLoop`, or animated.

```javascript
function setup() {
  createCanvas(1200, 1200);
  // Initialize your system
}

function draw() {
  // Your generative algorithm
  // Can be static (noLoop) or animated
}
```